Claude Sonnet 4.5 is retired on Anthropic-operated platforms, where all requests to it fail. Claude Opus 4.5 is deprecated on the same platforms. Partner-operated platforms set their own retirement schedules. The recommended replacements for both models don't accept a prefill, which is an `assistant` message placed last in `messages` for Claude to continue, so a migration can't carry a prefill over.